**C#: a `tool_use` block in my stored history never reaches the API. Who dropped it?**

*The assistant turn also contains a `fallback` block. I use `BetaRefusalFallbackHandler`.*

The handler did, by design. In the Claude C#, Go, and Java SDKs, the client-side fallback middleware (beta) cleans any history turn that has a `fallback` block, the marker for a handover to another model after a refusal. Besides the `fallback` blocks themselves, it removes these when they come before the last `fallback` block in that turn:

- thinking blocks
- `connector_text`
- every `tool_use`
- each `server_tool_use` that has no result

Your `tool_use` sat ahead of the last handover, so it was left out of the request. The other SDKs clean less: Python, TypeScript, and Ruby remove none of these, and PHP removes only unanswered `tool_use` blocks on streaming requests.